**Q: How can I tell how many tokens Claude spent reasoning on a request?**

Read `usage.output_tokens_details.thinking_tokens` in the Messages API response. That field reports the number of thinking tokens the model used. It is handy with extended thinking, the deprecated Claude API mode where you set `budget_tokens` on models such as Claude Haiku 4.5 or Claude Opus 4.5. The budget is only a target, and those models may stop well short of it, so the value you requested does not tell you what was consumed. Compare the reported count with your budget, look at the quality of the answers, and adjust `budget_tokens` from there.